`SubagentStop` hooks in the Claude Agent SDK for TypeScript briefly had power over structured output. Version 0.3.353 let them block structured output or read it in `last_assistant_message`, and version 0.3.354 reverted that ability. Code written against the 0.3.353 behavior should move to the replacement that the 0.3.354 release named: a `PreToolUse` hook on `StructuredOutput`.